**Can I treat Claude's thinking titles as a heartbeat for my progress widget?**

They aren't regular enough for that. Thinking titles, the status lines that the Messages API streams in beta with `thinking.display` set to `"titles"` and the `thinking-display-titles-2026-12-01` header, follow no guaranteed schedule. One thinking block can produce several titles while another produces none, and titles can stop before the reasoning is finished.

Build the widget around three rules. Display an indicator of your own until a title shows up. Don't conclude that the request has stalled because the titles paused. For a signal that keeps showing progress after titles stop, add an estimated token count to the same stream.